Site foremen using a construction-estimate app want a status line that says what the agent is doing and whether it needs them. The Java developer has the stream from the Claude Managed Agents session open and needs to know which values to pull from it.

An agent tool-use event supplies three. Once `event.isAgentToolUse()` is true, `event.asAgentToolUse()` returns the call. `call.name()` identifies the tool, which suits the status line. `call.evaluatedPermission()` reveals a paused call when it equals an `Optional` holding `ASK`. `call.id()` is what goes into `.toolUseId(...)` on the `BetaManagedAgentsUserToolConfirmationEventParams` that allows or denies it.

```java
var ask = Optional.of(BetaManagedAgentsAgentEvaluatedPermission.ASK);

// inside the stream loop
if (event.isAgentToolUse()) {
    var call = event.asAgentToolUse();
    System.out.println("\n[Using tool: " + call.name() + "]");
    if (call.evaluatedPermission().equals(ask)) {
        System.out.println("Needs a decision, id " + call.id());
    }
}
```